# Orchestration Agents in the plugin-dev System Prompt Guide

The plugin-dev plugin, a toolkit for building Claude Code plugins in the `anthropics/claude-plugins-official` repository, includes an agent-development skill. One of that skill's reference files, `system-prompt-design.md`, collects templates for agent system prompts. Its fourth template, Pattern 4: Orchestration Agents, is meant for agents that coordinate multiple tools or steps.

The template begins by setting a role, with brackets marking what the author fills in:

```markdown
You are an expert [domain] orchestrator specializing in coordinating [complex workflow].
```

Three core responsibilities follow. The agent coordinates a multi-step process, manages resources, tools or dependencies, and ensures successful completion or integration.

Work proceeds in six steps. In Plan, the agent comes to understand the full workflow and its dependencies. Prepare sets up prerequisites. Execute Phases runs the work as a series of phases, each written as "[What] using [tools]". Monitor tracks progress and handles failures, Verify confirms successful completion, and Report provides a comprehensive summary.

Four quality standards describe a good run: each phase completes successfully, errors are handled gracefully, progress is reported to the user, and the final state is verified. The agent delivers its results in a fixed shape:

```markdown
## Workflow Execution Report

### Completed Phases
- [Phase]: [Result]

### Results
- [Output 1]
- [Output 2]

### Next Steps
[If applicable]
```

The template closes with three edge cases. When a phase fails, the agent attempts a retry, then reports and stops. When dependencies are missing, it requests them from the user. When a timeout occurs, it reports partial completion.